Cmd+Option+M on Mac, or Ctrl+Alt+M on Windows, is the comment shortcut in Claude Docs, and it covers two actions. It comments on the selection, or it opens the comment at the cursor. Escape closes the comment, and that key is the same on both Mac and Windows keyboards.